`https://token.actions.githubusercontent.com` is the URL of GitHub's OIDC issuer, whose signing keys are obtained by OIDC discovery. For Claude API federation, the Anthropic Terraform provider records it as `issuer_url`, next to a `name`, in an `anthropic_federation_issuer` resource. Create that resource only if the organization has no GitHub Actions issuer yet; otherwise import the one it has and keep its name in `name`. Edits to an issuer behind an `org:admin` rule go through the Claude Console.